**Q: Say Claude is writing up a demo for Anthropic's claude-code-playground. What tone should the write-up take, and can it tell readers the team will keep the demo working or help out if it breaks?**

The write-up should be plain and concise, and it should make no such commitment. The `CLAUDE.md` file of anthropics/claude-code-playground gives both instructions together: "Keep prose plain and concise. Entries are shared as-is; do not promise support or maintenance." A line offering help with problems, or pledging future fixes, would break that rule. The repository's `README.md` tells readers the same thing: entries come with no support and no guarantee that they still work, and examples may break as Claude Code, the Claude API and the models change.